A volunteer who maintains a hobby astronomy club's website knows what heavy automated traffic does to a small server. When he starts having web pages read for his own projects, he asks whether he is adding to that load on other people's sites. Lyrenth's listing in the Claude marketplace addresses this. Lyrenth is a plugin that turns public URLs into clean Markdown, and according to the listing, its reads resolve through Lyrenth's shared cache, a common store of pages. The stated effect is that "a page many agents want is served without hammering the origin," the origin being the site that hosts the page. The claim is Lyrenth's own. It describes how reads are resolved, which he performs with the `read_url` tool for one page or `read_urls` for up to 20.